Given a traveler's question and twenty destination write-ups, an app built on Claude may want those write-ups ordered by how well they match the question. Voyage AI by MongoDB, a third-party provider, offers models for exactly this: pass in the query and the document list, and get the documents returned in relevance order. A 32,000-token context length applies to `rerank-3`, `rerank-3-lite`, `rerank-2.5`, and `rerank-2.5-lite` alike. Such models are called rerankers, and you invoke them with `rerank()`.